Two error tickets landed on the same morning at a veterinary scheduling company, both from services just pointed at Claude Fable 5.2 (`claude-fable-5-2`). The appointment booker insisted that Claude call its calendar function on every turn. The reminder writer carried old randomness settings meant to vary its wording. Both got a 400 error back.

The tickets match two kinds of request setting that can produce a 400 on Claude Fable 5.2. One is forced tool use, meaning `tool_choice` set to type `any` or type `tool`. The other is certain values of the sampling parameters `temperature`, `top_p` and `top_k`.

For the booker, the fix is to stop sending either forced type. For the reminder writer, it is to omit all three sampling parameters. Anthropic's Thinking and tool choice page covers the first case, and its Sampling parameters page lists the rejected values.